A head of research informatics worries that a single AI tool, cut off from the lab's experimental records, will not help her scientists much. Benchling made a related argument on Anthropic's Claude for Life Science Teams page: "AI in R&D only works through an ecosystem." It said Anthropic is doing this right by "bringing together the best technologies while putting access, governance, and interoperability first." Benchling also explained why it sees itself as uniquely positioned to contribute. For more than a decade, it said, scientists have trusted it "as the source of truth for experimental data" and to modernize their workflows. Benchling added that it is now building AI to power this next chapter of R&D.